**Q: How does a launch-your-agent session end?**

Anthropic's launch-your-agent skill for Claude Code ends by invoking another command, which owns the close:

```
/wrap-up
```

It reopens the overview page, `agent-overview.html`, which is the spec sheet for your agent. It then gives a recap table of the Claude Managed Agents primitives you now have, the run log, 1–2 extensions tailored to what you built, and a hygiene sweep. The repository's README adds that you can also run `/wrap-up` any time later to refresh the overview page, recap every primitive you own and get the next 1–2 upgrades suggested.